Anthropic's example customer support chatbot for Claude consists of Python functions callable within a Streamlit environment, Streamlit being a Python framework that supplies the test chat interface. That setup does not cover deployment. Running Claude as a real-time support chatbot requires an API service, which can be approached in two steps: create an API wrapper that turns the code into an HTTP service, then build a web interface for interacting with the agent.